**Annotated exchange: reading a bash tool response field by field**

This request, written with the Anthropic Python SDK, offers `claude-opus-5-6` the bash tool. The definition has only its two required fields, `type` and `name`, and `name` must be `bash`.

```python
client = anthropic.Anthropic()

response = client.messages.create(
    model="claude-opus-5-6",
    max_tokens=1024,
    tools=[{"type": "bash_20250124", "name": "bash"}],
    messages=[
        {"role": "user", "content": "List all Python files in the current directory."}
    ],
)
```

A response to it looks like this:

```json
{
  "id": "msg_01XAbCDeFgHiJkLmNoPQrStU",
  "model": "claude-opus-5-6",
  "stop_reason": "tool_use",
  "role": "assistant",
  "content": [
    {
      "type": "text",
      "text": "I'll list all Python files in the current directory for you."
    },
    {
      "type": "tool_use",
      "id": "toolu_01A09q90qw90lq917835lq9",
      "name": "bash",
      "input": {
        "command": "ls *.py"
      }
    }
  ]
}
```

**`stop_reason`.** The value `"tool_use"` signals that Claude is calling a tool.

**The `text` block.** It announces a listing but contains no file names. Nothing has run yet, because the bash tool is a client tool: Claude only names the command, and execution belongs to your application.

**`id` and `name`.** The `tool_use` block has its own `id`, separate from the message `id`, and its `name` is `bash`.

**`input`.** Here it holds `command`, the bash command to run. The other field Claude can set is `restart`, which arrives as `{"restart": true}` and asks for the bash session to be restarted. `command` is required except when `restart` is used, so code that reads `input` should check for a restart first.

The next move is yours: run `input.command` in the bash session your application owns, then return what it printed in a `tool_result` block.